Engineers who have heard of Claude Code but never tried it are most often held back by one thing: they do not know where to begin. What gets them to make an attempt is seeing someone they trust use it under familiar conditions, meaning their codebase, their workflows and their constraints. Tools spread in an organization when such a person shows they are worth the effort. This account of why adoption stalls, and what restarts it, comes from the Claude Code champion kit in the Claude Help Center.